**From Fable to Haiku: where append-only is advised**

Claude Haiku 5.5 shares a requirement with Sonnet 5.5+, Opus 5.5+, and versions 5.1 and 5.2 of both Claude Fable and Claude Mythos. On each of them, reasoning sent back to the Claude API stays valid only while the conversation before it is unchanged, so conversations should grow by appending. This behavior is named preserved thinking, and the Prefix checks page is where the currently covered models and the append-only recommendation are published.